`Value()` and `Raw()` are the two methods that the Anthropic C# SDK's contributor guide, CLAUDE.md, gives for comparing enums. The first is checked against an enum member and the second against the wire string:

```csharp
x.Value() == Enum.Member
x.Raw() == "wire_value"
```

`ToString()` is never used for this, because it returns JSON with the quotes included. When the Claude API sends a value that the SDK version doesn't know, `Value()` yields an undefined member, and that member can't be re-serialized.